**I was told the whole Compliance API runs on one budget of 600 requests per minute. My Security posture calls hit 429 well below that. Is this a bug?**

Probably not. The 600 requests per minute for each parent organization is the shared limit across all `/v1/compliance/*` endpoints, but Security posture has an additional, lower limit of its own. Like the shared limit, it is keyed to your parent organization.

A Security posture request that passes the shared limit is also counted against the endpoint's limit. One consequence matters for retry loops: when the endpoint's own limit refuses a request, that request has already spent one unit of the shared budget, which your other Compliance API calls draw on too.